`[Company]_Initiation_Report_[Date].docx` is the primary deliverable of Task 5 (Report Assembly) in the initiating-coverage skill, part of Anthropic's anthropics/financial-services repository. The skill's reference gives `Tesla_Initiation_Report_2024-10-27.docx` as a sample filename. The supporting deliverable is `[Company]_Financial_Model_[Date].xlsx`, the financial model that comes from Task 2. Both files should be packaged together for final delivery.